**Q: I administer our Enterprise admin console gateway. After people updated Claude Code, the gateway started refusing requests that involve tool search. What's the fix?**

Check the error code first. Claude Code 2.1.359 (January 5, 2027) changed sessions at an Enterprise admin console gateway so that they send tool search requests, which is why your gateway began seeing them after the update.

If the gateway refuses those requests with an error other than 400 or 422, turn off "Enable tool search" in the console. That advice was given specifically for refusals with other codes, so a 400 or 422 response falls outside it. The switch is in the Enterprise admin console.